**Claude Opus 5.6 with system messages on Amazon Bedrock?**

*Planning on Opus 5.6 via Amazon Bedrock with `role: "system"` messages mid-chat. Supported?*

It depends on which Bedrock offering you use. On Amazon Bedrock, the Messages API supports mid-conversation system messages for Claude Fable 5.1, Claude Mythos 5.1, Claude Fable 5, Claude Mythos 5, Claude Opus 5.5, Claude Opus 5, Claude Opus 4.8, Claude Sonnet 5.5, and Claude Haiku 5.5. Claude Opus 5.6 is absent from that list, as are Claude Fable 5.2, Claude Mythos 5.2, and Claude Sonnet 5.6. Amazon Bedrock (`bedrock-runtime`) has a separate list that does include those four models, through InvokeModel only and not Converse.